Ravi, a backend engineer, starts Claude Code from a service folder deep inside a git repository. His personal settings file, `.claude/settings.local.json`, lives at the repository root, so he wrote a permission rule beginning with `/` and spelled the path out from the top of the repository. The rule doesn't match the files he had in mind.

The file's location doesn't determine where its paths begin. Even when Claude Code keeps `.claude/settings.local.json` at the repository root, a permission rule that starts with `/` anchors at the session's primary working directory. The same holds for a relative sandbox path in that file.

To fix the rule, Ravi should write the path as seen from the session's primary working directory and not from the repository root, and check any relative sandbox paths in the file the same way.